**Why a thread on Amazon Bedrock lacks a memory tool**

When a thread in a Claude Managed Agents session on Amazon Bedrock (beta) is not offered a memory tool, three things are worth checking. Does the session have a `memory_store` resource? For a writing tool such as `memory_write`, is some store attached as `read_write`? Finally, is the tool enabled for the agent that this particular thread runs? Only that agent's configuration counts, specifically its `memory_toolset_20261030` entry in `tools`.